**Cash position and sales trend on a single page**

To see several parts of the business at once, an SMB owner can have Claude assemble a cross-functional snapshot that fits on one page. Among its contents are the sales trend from Stripe, Square, or PayPal and the cash position from the company's ledger in Zoho Books, Xero, QuickBooks, NetSuite, or MYOB. In the Claude for Small Business plugin, the skill that builds this snapshot is `business-pulse`.